Every request in Sofia's engineering channel ends the same way: "That environment or repo isn't configured for Claude Code. Check claude.ai/code and try again." As the team's admin, she is about to build a fresh environment at that address.

In Claude Tag, this message means the scope's pinned environment isn't set up. A scope is a level where settings apply, such as a channel or its workspace, and the pinned environment is the one chosen there for running sessions. Sofia should check which environment the channel uses and pick a working one in the scope's picker. If the one she wants isn't listed, she creates it as an organization-shared environment from the **Cloud environments** page in admin settings, then pins it on the scope. An environment created at `claude.ai/code` belongs to her individual account and never appears in the picker. A new thread confirms the result.